To read the follow-up actions from a Zoom AI Companion summary, look at the `next_steps` list; topic words are in `keywords` and the prose is in `summary`. All three are nested in `summary_content`. Alongside that object sit identifying fields and start and end times for both the meeting and the summary, for example:

```javascript
"meeting_uuid": "abc123...",
"meeting_id": 12345678901,
"meeting_topic": "Weekly Team Sync",
"meeting_start_time": "2024-01-15T10:00:00Z",
```

This shape is the sample response that the partner-built Zoom plugin for Claude shows for `GET /v2/meetings/{meetingUUID}/meeting_summary`.